A developer runs a recipe-planning assistant that forgets each household's favourite dishes between chats. She keeps pasting a growing list of preferences into every prompt, and she wonders whether a separate API exists for persistent notes.

The memory tool on Claude Platform fits this need, and it is used through the Messages API, where its status is Available. The memory tool lets Claude create, read, update and delete files under `/memories` that persist from one conversation to the next. She sends her requests to `/v1/messages` with the `memory` tool. Claude requests file operations, her application runs each one against storage she controls, and it returns the outcome in a `tool_result` block. With the tool enabled, the memory directory is checked before a task starts, so saved preferences are read back on demand.